Priya leads a working group for the Model Context Protocol (MCP), and her employer has asked how long her protocol proposal will be "in front of the judges" once it gets scheduled. She had guessed a single afternoon, since there is one meeting.

The process she is entering is the formal review of a SEP, the kind of proposal that MCP's Core Maintainers review and vote on. A formal review takes three weeks, counted from the day the meeting agenda is published to the day the acceptance vote ends. The agenda appears 2 weeks before the Core Maintainer meeting, and the vote that follows the presentation stays open for 7 calendar days.

Priya should plan for those three weeks, not just the meeting. The three weeks do not include time spent waiting in the SEP review queue, where a submission does not guarantee review time.